Seeing a result for a custom tool call obliges a C# client of Claude Managed Agents (beta) to block two routes to running that tool. If the call was allowed and is waiting in the `approved` dictionary, it has to come out. If the call has not shown up yet, which happens because the server's result may precede it in the stream, its ID has to be remembered in the `closed` set that guards the call case. The event that triggers both updates is `BetaManagedAgentsUserCustomToolResultEvent`.

```csharp
switch (e.Value)
{
    case BetaManagedAgentsUserCustomToolResultEvent result:
        closed.Add(result.CustomToolUseID);
        approved.Remove(result.CustomToolUseID);
        break;
    case BetaManagedAgentsAgentCustomToolUseEvent call when !closed.Contains(call.ID):
        // only calls without a result reach this point
        break;
}
```